**Q: What are the exact clicks to let PR Steward use a Claude Tag bundle, and can I limit it to one repo?**

To turn on a Claude Tag bundle for PR Steward:

1. Go to **Organization settings > Claude Tag**, select the **Bundles** tab, and open the bundle.
2. Under **Where it applies**, turn on the switch in the **PR Steward** row and click **Save changes**.

This switch isn't scoped to one repository. It covers every credential in the bundle, for every pull request that PR Steward works on in your organization. Because PR Steward works unattended, limit each credential to the hosts and permissions that building and testing need.